Incumbent cost, written c*, is the price of the best passing configuration so far in the model × effort walk, an eval-driven search over Claude tiers and effort levels. Cells projected above c* are pruned without being run, though a pruned cell is deferred and can return if projections recalibrate. On the frontier-hard eval the walk prunes the mid tier's high-effort cell this way. The real program ran that cell, spending real money to learn only that it was priced above the incumbent.